A changed workflow or falling evaluation scores mean that an Agent Skill is due for an update, and the resulting version should be promoted only once the entire evaluation suite passes. Repeated evaluation failures or a retired workflow mean that the Skill should be withdrawn instead. Enterprises managing Skills for Claude make these decisions in the sixth lifecycle step, named iterate or deprecate.